The head of risk at a payments startup is mapping out where his small fraud team loses money. Some losses come from fake sign-ups, some from criminals hijacking real customers' logins, others from bad transactions or dishonest sellers on the platform. He wonders whether one source of fraud signals could serve all of these problems or only one of them.

According to Trustfull's listing on the Claude marketplace, fraud teams use Trustfull's intelligence in five areas: account creation, account takeover, payments, merchant risk and ongoing investigations. Those areas line up with his list, since account creation covers new sign-ups, account takeover covers hijacked logins, and merchant risk covers the sellers. Trustfull is a fraud intelligence platform whose signals come from phone numbers, email addresses and IP addresses, and its connector makes that intelligence available inside Claude.